**My MCP App tool returns an image block and puts the real data in `structuredContent`. Why does Claude seem to ignore the data?**

Claude reads `structuredContent`, as JSON, only when it gets no text at all from the result's `content`. A block of another type, such as your image, also reaches Claude as text, so `structuredContent` goes unread.

For an app tool, a tool registered in your view for Claude to call, place whatever Claude needs in a `text` block, since those are the blocks Claude reads in `content`. A TypeScript handler that has added an item called `name` to a list can return:

```ts
return { content: [{ type: "text", text: "Added " + name + "." }] };
```